REPL state persistence in the Claude API code execution tool, and eligibility for programmatic tool calling, both started at the same tool version. It worked with Claude Sonnet 4.5 and newer, Claude Opus 4.5 and newer, Claude Mythos 5, and Claude Fable 5, and it needed no beta header. Seven SDKs (C#, PHP, Ruby, Java, Go, TypeScript, and Python) began supporting it on June 18, 2026. The value to place in the tool's `type` was `code_execution_20260120`.